**Q: My Cardputer-Adv already went through m5-onboard last week and I only want the apps put back on. I assume there's a way that skips the firmware flash?**

There is. The m5-onboard skill from the cwc-makers plugin installs or refreshes apps on an already-flashed M5Stack device with `install_apps.py`, and no re-flash is involved:

```
python3 scripts/install_apps.py --port <PORT> --src buddy
```

Replace `<PORT>` with whatever the `detect.py` script printed on the last full run, for example `/dev/cu.usbmodem1101`, `/dev/ttyACM0` or `COM3`. The value `buddy` names the shipped app bundle, and `--src` also accepts any path to a directory of `.py` files. Run the command from the `onboard/` directory of your `moremas/build-with-claude` clone.